**I'm new to this. After my listing is in the Claude directory, is there some other dashboard where I manage it or take it down?**

You keep using the place where you submitted it. The developer portal at claude.ai/directory/manage covers the whole life of a listing in Anthropic's directory of plugins and connectors. In that one portal you can:

- Submit a listing
- Follow each submission's status
- Publish new versions
- See usage
- Change the listing
- Delist it

Taking a listing down is called delisting, and it happens in the same portal as everything else. The "Track your directory submission" guide explains what each status there means.